**This box has only the AWS CLI and cURL, no SDK. Can I still smoke-test Claude Opus 5.6 on Amazon Bedrock from it?**

You can. Export your AWS CLI credentials into environment variables, and cURL signs the `bedrock-runtime` request with them:

```bash
eval "$(aws configure export-credentials --format env)"

curl https://bedrock-runtime.us-west-2.amazonaws.com/model/global.anthropic.claude-opus-5-6/invoke \
  --aws-sigv4 "aws:amz:us-west-2:bedrock" \
  -u "$AWS_ACCESS_KEY_ID:$AWS_SECRET_ACCESS_KEY" \
  -H "x-amz-security-token: $AWS_SESSION_TOKEN" \
  -H "content-type: application/json" \
  -d '{
    "anthropic_version": "bedrock-2023-05-31",
    "max_tokens": 1024,
    "messages": [{"role": "user", "content": "Hello, world"}]
  }'
```

The key pair goes in `-u`, and the session token travels in the `x-amz-security-token` header. If you later test a model whose ID contains a colon, such as Claude Haiku 4.5 (`anthropic.claude-haiku-4-5-20251001-v1:0`), use cURL 8.9.0 or later, which signs that path correctly. Claude Opus 5.6 is a Covered Model, so meet its data retention requirement first.